**Design note: per-turn effort for a support assistant on the Claude API**

*Background.* We swept effort, the Claude API setting that scales thinking and tool-call depth, by running one sample of requests at each level on the same model. We did not assume that our harder questions needed `high`, since on one published deep-research benchmark the scores barely moved across `low`, `medium` and `high` while cost per task rose. Only a sweep of our own traffic could settle it. Our curve came back mixed: most tasks passed at the lower level, and a few flipped to failing.

*Decision.* A mixed curve is the case for varying effort between user turns. Routine turns run at the lower setting, and effort rises only for the turns that need it.

*Mechanism.* We use the per-message form of effort, because it keeps the cached prefix, the repeated start of the prompt that prompt caching reuses. Changing top-level effort mid-session would invalidate the cache. We must confirm that the per-message form is accepted for our model before shipping.

*Routing.* Some component has to decide which turns are hard, and there are two options:

- The task type, where the application already knows it. A turn that arrives through our bug-report form is labeled without further work.
- A classifier for the remaining turns. Its own cost and its mistakes count against the saving.

*Validation.* This is a tradeoff between capability and cost, so it goes through the eval like any other. We make this one change, compare quality and cost per completed task, and then keep or revert it.